**Who decides when a Claude model retires on Google Cloud's Agent Platform: Anthropic or Google?**

Google does. For the models that Claude Models on Google Cloud (Google managed) serves, the lifecycle dates are set by Google, and they can differ from the schedule that applies to the Claude API. If you run the same model on both platforms, track two sets of dates.

The place to find a model's current retirement date for this offering is Google Cloud's "Anthropic Claude models on Agent Platform" page. Check it for anything already marked deprecated there, such as Claude Sonnet 4 (`claude-sonnet-4@20250514`) or Claude Opus 4.5 (`claude-opus-4-5@20251101`). Anthropic's Model deprecations page explains what the terms Deprecated and Retired mean.